**I have a public GitHub repo with a folder of skills. I assume I can point Claude Tag at it as is?**

No, for two possible reasons. A Claude Tag skills repository must be a private or internal GitHub repository. A public one can't be selected when you register it as a plugin marketplace, so fork it into a private repository first.

The layout matters too. The repository has to be arranged as a Claude Code plugin marketplace: a `.claude-plugin/marketplace.json` file at the root that lists each plugin, plus one folder per plugin. Each plugin bundles one or more skills, which are the instruction sets that teach Claude a tool or process.